**Q: I have an Agent Skills folder with a SKILL.md and a few scripts. If I serve it from my MCP server, do I bundle the whole folder into one resource?**

No. SEP-2640, the Model Context Protocol (MCP) Skills Extension proposal (created 2026-04-23, status Final), exposes every file in the skill directory as a separate MCP resource. A skill is a directory containing at least a `SKILL.md` of workflow instructions for an agent. Servers SHOULD use the `skill://` scheme, where URIs take this form:

```
skill://<skill-path>/<file-path>
```

A `pdf-processing` skill therefore yields `skill://pdf-processing/references/FORMS.md` and `skill://pdf-processing/scripts/extract.py` as two distinct resources. SEP-2640 is preserved as the design that was accepted, so check the current MCP specification for authoritative requirements.